**Java annotated classes, Go struct tags, Ruby `BaseTool`: missing required fields**

Annotated classes in Java, `jsonschema` struct tags in Go and `BaseTool` subclasses in Ruby are how those Claude SDKs generate tool schemas for the beta Tool Runner. None of the three rejects input in which a required field is absent. That gap becomes relevant with `eager_input_streaming`, since the Claude API then stops validating the streamed parameter. Such a tool must perform its own validation inside `run`. If it does not, `eager_input_streaming` should stay off for that tool.